**I heard that when Epic's head of R&D asks one of his teams for a status update, he gets a link to a Claude chat instead of a report. Is that true?**

Yes, by his own account. Seth Hain, SVP of R&D at Epic, said at Anthropic's "The Briefing: Enterprise Agents" that whenever he asked Epic's access-to-care team for a status update, he got a link to a Claude conversation that answered the question. The team works with Epic's customers on getting patients scheduled with the right specialist from the start, and it had built a shared Claude project to discuss what was happening across those customers. Hain described Claude's role there as "functioning as part of the team, not just as an assistant."